The `BetaDream` object returned by Archive a Dream in the Claude API's Dreams API (research preview) describes a job that reorganizes a memory store. In the example response, `inputs` and `outputs` are arrays of memory store entries, `output_behavior` is an object with a `type`, and `usage` holds four token counts. This excerpt shows those fields:

```json
{
  "inputs": [{"memory_store_id": "x", "type": "memory_store"}],
  "output_behavior": {"type": "create_new"},
  "outputs": [{"memory_store_id": "memory_store_id", "type": "memory_store"}],
  "usage": {
    "cache_creation_input_tokens": 0,
    "cache_read_input_tokens": 0,
    "input_tokens": 0,
    "output_tokens": 0
  }
}
```